Launching Claude Code from inside a git worktree (an isolated checkout) and resuming its session interactively is the most common way to end up with a worktree that Claude Code can't vouch for from the launch location. The session's binding to the worktree survives. In that common case, launch from the main checkout instead, and the worktree needs no recreation; for other causes, follow the fix given in the remainder of the text. The message to look for opens with `Could not re-enter your worktree <path>`.